Three rules govern `display_name`, the string that gives a Claude Tag Bundle credential its name. The text has to stay on one line, it can't be blank, and it can't include `sk-ant-`. The field is required in a request that adds a credential through the Claude Tag API, which is in beta and offered to Claude Enterprise organizations only. A value such as `Cloud Storage reports` meets all three rules.